Tasklet customers used its Claude-based agents for intelligent email triage, revenue reconciliation across tools like Stripe and Ramp, multi-source research, deal desk pipelines and competitor monitoring, according to Anthropic's case study. One customer built an entire multi-agent back-office system for a venture capital firm in under a week. Users reported getting working automations in minutes, compared with the days or weeks a traditional workflow build would take.